**Briefing: where data goes when the Receipts plugin runs**

Receipts is a Claude Code plugin from the Claude plugin marketplace. It produces a personal Claude Code impact report that a user can bring to a manager to justify usage, or draw on for a self-review. This briefing follows the data through the plugin in three stages, as its marketplace listing describes them.

**Stage 1: collection on the machine.** The plugin opens the session transcripts that Claude Code keeps in `~/.claude/projects`. In the projects named in those transcripts, it runs read-only git commands, then checks the transcripts against the local git history. The listing states that this mining, the work of extracting information from transcripts and repositories, is done locally.

**Stage 2: what is sent out.** One thing leaves the machine so that the report can be written. The listing describes it this way: "only a small aggregate summary (counts and project names) is sent to write the report". Project names are therefore part of what is transmitted, together with counts.

**Stage 3: where the report ends up.** By the listing's account, the finished report is saved to the user's home directory. It remains on the user's machine and is "published nowhere".

Of the three stages, the second is the only one in which the listing says that data is sent anywhere.